# A mentoring conversation about refusals

Two developers are reviewing a workload authorization grant (beta) on self-hosted Claude Managed Agents, where the server trades a signed JWT identifying an agent for an OAuth token to call an MCP server.

**Junior:** I declared the MCP server on the agent with its toolset and exact URL. Should the declaration have an `auth` field?

**Senior:** No, leave it out, and keep the declaration on the agent rather than the session. The credential lives in a vault:

```json
{"type": "wag", "mcp_server_url": "https://mcp.example.com/tickets", "scope": "tickets:read"}
```

**Junior:** Is `scope` required?

**Senior:** Without it, the authorization server's rules set the access. With Keycloak, always set it. Several scopes go in one space-separated string.

**Junior:** How does the authorization server know my agent?

**Senior:** It has to allow the agent's ID, and the ID of each subagent that calls the MCP server, for that server and scope. We prove the limit by running an agent that it doesn't know, with the same entry and vault. The servers' logs for that session ID must show `cause` `grant_refused` and `answer` `invalid_grant`.

**Junior:** And the scope limit?

**Senior:** Use the allowed agent and a test vault whose credential adds only an existing scope that the agent can't have. Expect `grant_refused` with `invalid_scope`.

**Junior:** What if that session's logs show no refusal?

**Senior:** Then the test passes only when the administrator confirms that they issued the token without that scope.